**Letting Claude work in a browser and on a desktop in one request**

A task such as copying a webpage heading into an open text editor needs a web browser and a desktop. The beta browser and computer toolsets in Anthropic's Python and TypeScript SDKs handle this in a single request: put both toolset instances in the `tools` list, for example `tools=[browser, desktop]` in Python. You write no dispatch code when the SDK's tool runner drives the loop. Every call Claude makes is labeled `browser` or `computer`, the runner delivers it to the corresponding instance, and the field holding that label is `toolset_name`.